**Vercel KV in the Vercel self-hosted sandbox quickstart**

A Vercel KV store enables sandbox reuse in the Vercel self-hosted sandbox quickstart from anthropics/claude-quickstarts. It takes effect when the store is attached and both `KV_REST_API_URL` and `KV_REST_API_TOKEN` are set. The webhook function then records the mapping `session_id → sandbox_id`. On the next `run_started` event for that session, it reuses the sandbox if it is running, and it calls `extendTimeout()` so that an active session keeps its VM across turns.